The skip rules in Step 2 of the Claude for Manufacturing `onboarding` skill decide which document requests a live connector makes unnecessary. With NetSuite live, the whole part master / routing export line is skipped. With Infor M3 live, only the part master is skipped: M3 gives this plugin no routings, so the routing export is still asked for. Maintenance history is skipped when a connector to the plant's CMMS (maintenance management system) is live, a state shown as `live (custom)`.